**Q: How many times does Claude Code retry a failing API request? Can I set it to 50?**

The setting is `CLAUDE_CODE_MAX_RETRIES`. It defaults to 10 and is capped at 15, so 50 is above what it normally allows.

The exception is `CLAUDE_CODE_RETRY_WATCHDOG`. When that is set, the default number of retries is higher and the cap no longer applies.

Keep the effective limit in mind if you monitor Claude Code with OpenTelemetry. The retries happen internally, and Claude Code emits one `claude_code.api_error` event only after it gives up, with the number of attempts recorded in the event's `attempt` attribute.